**Handling failures when retrieving an RBAC Role**

A request for a role-based access control (RBAC) Role through the Claude API can fail in two ways: with one of the general HTTP errors common to every method, or with an error specific to the Get RBAC Role endpoint. The HTTP status alone does not separate the specific errors, since two of them share status 400. To tell them apart, a client reads the code from the response body at `error.details.error_code`. Get RBAC Role is available only to Claude Enterprise organizations.